The connection test to her staging VM passed, and Aiko, a web developer, is unsure what stands between that and Claude actually editing her project there.

A few steps remain in setting up a Claude Desktop SSH session, where Claude Code runs on the remote machine. First she saves the connection by selecting the **Add SSH connection** button. In the **Select remote folder** dialog she opens the folder containing her code and selects **Select folder**. If that dialog doesn't appear, she selects **Choose folder** beside the environment selector; should a menu open, she picks **Folders** if it's shown, then the **Open a folder on** item for her connection.

Desktop may ask `Trust this workspace?`, and she selects **Trust workspace** only if she trusts the folder's contents. Typing a task in the prompt box and pressing **Enter** starts the session.